**Decision guide: is Zoom Scribe the right product for the job?**

The partner-built Zoom plugin for Claude, kept in the anthropics/knowledge-work-plugins GitHub repository, has a Scribe skill that helps a developer pick the correct Zoom product. Scribe sits under Zoom's `AI Services`, yet related products may point users in other directions, so the choice starts with what the application needs to capture.

| What the application needs | Zoom product | Role in the skill's guardrail |
|---|---|---|
| A transcript of a file or of media in storage | `scribe` | file/storage transcription service |
| A live meeting stream | RTMS (`rtms`) | live media stream ingestion |
| Visible capture inside the meeting | Meeting SDK Linux bot | participant bot capture / raw recording |
| Summaries and transcripts that Zoom generates | AI Companion / REST APIs | not one of the three guardrail entries |

A second question arises when the goal is larger than a transcript. Some AI Services and Scribe blog material places Scribe inside wider voice-insights workflows: post-call summaries, ticket enrichment, compliance logging, searchable archives, customer-support QA pipelines, and downstream analytics driven by sentiment or keywords. The skill accepts these as valid architectural use cases, but it holds that they add nothing to the Scribe endpoints that are currently documented.

The resulting rule divides the work in two. Transcript generation goes to `scribe`. Sentiment, classification, QA scoring and summarization go to a downstream pipeline that the developer owns. When a blog post seems to suggest a real-time or analytics endpoint that the documentation lacks, the skill says not to infer that endpoint from the phrasing alone.